Reproducing a Contribution, preparing derivative works from it, publicly displaying or performing it, sublicensing it, and distributing it or those derivative works are all permitted to Anthropic and to recipients of software that Anthropic distributes. The copyright license behind these rights is irrevocable, perpetual, worldwide, non-exclusive, no-charge and royalty-free. Contributors grant it through Section 2 of the Individual Contributor License Agreement, version 2.2, for Claude for Financial Advisors.